**Changing where Claude browses by default**

A freelance designer is tired of adding "not in my Chrome, please" to every web request. What he needs is the **Preferred browser** setting, which decides whether Claude uses the built-in browser of Claude Desktop or Claude in Chrome, the extension that works in his own Chrome browser. He can change it at any time:

1. Go to **Settings > Capabilities** and find **Where Claude works**. If it isn't there, go to **Settings > General** and find **Tasks**.
2. Under **Preferred browser**, choose **Built-in browser** or **Chrome (Claude in Chrome)**.

In the legacy layout, where the message box shows **Chat** and **Cowork**, **Preferred browser** is in **Settings > Cowork** instead.

He picks **Built-in browser**, which comes with Claude Desktop for macOS, Windows, and Linux (beta) on Pro, Max, Ultra, Team, and Enterprise plans, unless an organization's owner has turned it off.